**Q: Reviewing a pull request and I see `managed-agents-2026-04-01` hard-coded. Can we drop it? What is it for?**

Keep it if the code uses outcomes. That string is the beta header that Claude Managed Agents outcomes require. Outcomes is the beta feature in which an agent iterates until its work satisfies a rubric. Beta headers in general give you access to experimental features and new model capabilities before those become part of the standard API.

You may also see the value passed explicitly when code lists the files that a session produced, because filtering by `scope_id` needs the same header. In the Python SDK:

```python
files = client.beta.files.list(scope_id=session.id, betas=["managed-agents-2026-04-01"])
```